A site reliability engineer browsing Anthropic's GitHub repository anthropics/oncall-kit comes across a chat log about a queue-depth alert and wonders whether it exposes a real outage at some company. It doesn't. The file `test-fixtures/corpus/threads/INC-2020.md` is headed "INC-2020 — 2026-06-21 (FICTIONAL — test fixture)", meaning it is invented sample data.

The thread follows the shape of a typical incident. An `alerts-bot` posts that `mq-depth` is firing. A made-up engineer, Dan Kovac, looks at the `mq.depth` panel and searches the coordinator logs:

```
grep 'lease\|lock' coordinator.log
```

He then checks the releases feed for a deploy that touched the coordinator, names the root cause as "depth: serialized giant PR again", applies the fix "split batches", and resolves at +20m once metrics are back to baseline. None of these events actually happened.